A Claude Managed Agent whose job does not need the web should have both web tools disabled. In PHP this is done per tool, with one entry for fetching and one for searching in the toolset's `configs` list, each marked `enabled: false`. The entries come from `BetaManagedAgentsWebFetchToolConfigParams` and `BetaManagedAgentsWebSearchToolConfigParams` in `Anthropic\Beta\Agents` (PHP SDK 1.0.0+).

```php
BetaManagedAgentsAgentToolset20260401Params::with(
    configs: [
        BetaManagedAgentsWebFetchToolConfigParams::with(enabled: false),
        BetaManagedAgentsWebSearchToolConfigParams::with(enabled: false),
    ],
)
```